**Does Invesco have anything I can add to Claude?**

Yes. Invesco for Advisors is a plugin listed in the Claude marketplace at claude.com/marketplace/plugins/invesco-for-advisors, and its page offers an "Add to Claude" link. The listing sums the plugin up in one line: "Tools to help solve your investing and business challenges". That description covers two kinds of problem, those that concern investing and those that concern running a business, and the longer text on the page keeps to the same pairing by speaking of "your clients and your business". The wording is Invesco's own description of its plugin.